**Server teardown of `subscriptions/listen`**

A `subscriptions/listen` subscription, the long-lived notification channel of the Model Context Protocol (MCP), can be torn down by the server, for example at shutdown. SEP-2575 (Final, created 2025-06-18) sets a requirement for each transport. On HTTP, the server MUST close the SSE stream. On STDIO, it MUST send `notifications/cancelled` referencing the subscription's request ID. SEP-2575 preserves the design as it was accepted, and the current MCP specification gives the authoritative rules.